**Where to retest an AWS role connection in Claude Tag**

A valid test of a Claude Tag AWS role connection takes place in a new thread, inside a Slack channel that the connection applies to. Direct messages with `@Claude` don't qualify, because they are personal sessions rather than agent sessions. Moving the test to such a channel thread is the remedy when Claude has reported HTTP 403 with a reason beginning `request blocked: federated connections work only in agent sessions`.